**Does the longer-lived prompt cache cost more to fill?**

Yes. Claude Fable 5.2 and Claude Mythos 5.2 price cache writes by cache duration. Writing to the 5-minute cache costs $10 USD per million tokens, and writing to the 1-hour cache costs $16 USD per million tokens. Both rates sit above the $8 base input price of these models.

Suppose you cache 200,000 tokens of reference material. A 5-minute write costs $2.00, and a 1-hour write costs $3.20. The prices are identical on the two models, so one pair of write rates serves for both in an estimate.